Built-in commands and Skills ship with Claude Code, so the product includes some Agent Skills before you write any of your own. One of them is the Claude API skill, which is open source and bundled with the product. The bundle does not cover Anthropic's pre-built document Skills: the PowerPoint, Excel, Word and PDF Skills are unavailable in Claude Code. The full list of what ships is at https://code.claude.com/docs/en/commands.